Setup ran, yet the certificate authority (CA) of your Claude Enterprise MCP tunnel prints the same fingerprint as before. In the procedure for a CA that setup created, this sends you back: leave everything unrevoked, review the procedure's conditions, and begin again from **Delete the stored CA**. Had the fingerprint changed, you would wait for old pods to go away (Helm) and for the new server certificate to reach every added host (Docker Compose), then test with a tool call. This comparison belongs to the step **Check the new CA**.